A Java service at a wind-farm operator asks for Claude costs on two named projects, using the parent organization's key that reports across all regional child organizations. The response is a `400` error. In Claude Platform's usage and cost reports (beta, header `analytics-usage-cost-2026-08-24`), a parent key can filter by `claude_project_ids` or group by `claude_project_id` only if every organization that the request reads has access to project tags. One region without access makes the whole request fail.

The fix is to leave that region out by listing the other organizations in `organization_ids`. The Java SDK calls this parameter `organizationIds`, and the project filter `claudeProjectIds`. Elsewhere the organization parameter is `organization_ids[]` in curl, `organizationIDs` in PHP, `OrganizationIds` in C#, and `OrganizationIDs` in Go.